**Q: So Qualified Health's position is that its AI extends what doctors can do and isn't a substitute for their judgment?**

That is how founder Justin Norden, MD, describes it. In Anthropic's case study on Qualified Health and the University of Texas System, Norden said the company's Claude-powered system doesn't replace clinical judgment but amplifies it, enabling clinicians to apply their expertise at a scope that was previously impossible. He illustrated the point with chart review: "I could spend hours looking through charts and find things to worry about. But you can't do that on 10,000 patients." Qualified Health's platform pre-screens patients and then surfaces them to clinicians for review.